**Q: At my last job I was an Admin on Claude Enterprise and checked usage analytics all the time. Now I'm an Admin on a Team plan and can't view them. Is something broken?**

Nothing is broken; the permission differs by plan. On Claude Enterprise plans, Admins, Owners and the Primary Owner can all view usage analytics, which matches your earlier experience. On Claude Team plans, only Owners and the Primary Owner can view them, so the Admin role that worked for you before doesn't include this access now. Users can't view usage analytics on either plan. To get the numbers at your current company, ask an Owner or the Primary Owner.